**Same 429, different outcome on two machines**

On a help desk ticket, Olu sees that two analysts' 9:00 AM Claude jobs both got a 429 response from the provider. One job finished later, and the other gave up at once.

He should compare app versions. For scheduled tasks (prompts saved with a schedule) in Claude Desktop on third-party (3P), version 20.24353.0 or later retries a 429 response up to three times. Earlier versions don't retry a 429. Even a current version skips the retry when the error names a cause that lasts longer, such as a spend limit or a daily quota, so the error text is worth reading too.

An overloaded model is handled separately. In Claude Desktop 20.10192.0 or later, while the task's model is overloaded, the run first tries other models on the deployment's model list.